When several employee interviews concern the same topic, Ontora groups them under the name "interview campaign." The term appears in Ontora's Claude marketplace listing, which defines campaigns as "groups of interviews around a shared topic." The word also shows up in the connector's tool names, such as `create_campaign`, `list_campaigns`, `pause_campaign` and `resume_campaign`.